**How do I see what's attached to a session, and change or drop one item?**

The items attached to a session in Claude Managed Agents (beta), such as files and GitHub repositories, are called session resources. Four operations handle inspection and upkeep:

```
GET    /v1/sessions/{session_id}/resources                ListResources
GET    /v1/sessions/{session_id}/resources/{resource_id}  GetResource
POST   /v1/sessions/{session_id}/resources/{resource_id}  UpdateResource
DELETE /v1/sessions/{session_id}/resources/{resource_id}  DeleteResource
```

ListResources shows everything attached, GetResource fetches a single resource, UpdateResource modifies it, and DeleteResource removes it from the session. Updates use `POST`. Send `anthropic-beta: managed-agents-2026-04-01` on raw requests. The Python and TypeScript equivalents are `list`, `retrieve`, `update` and `delete` on `client.beta.sessions.resources`.